To exchange files with managed Model Context Protocol (MCP) servers in Claude Desktop on third-party (3P), an organization needs a recent enough build of the app. These transfers cover sending files to the HTTP servers among the managed ones and saving the files those servers return, and both actions are off by default. Anthropic lists their availability as Claude Desktop version 19.28495.1 and later.